**From `alt` text to a drawn picture in tmux**

Under tmux, a picture supplied by a Claude Code mod used to appear as nothing more than its `alt` text. It is drawn when two tmux options, `allow-passthrough` and `focus-events`, are both on and the terminal is kitty, Ghostty, or iTerm2 3.5+ with fullscreen rendering. Claude Code 2.1.310 made this improvement to the mod's `Image`.